Claude Tag's Gong connector authenticates to Gong with a credential that belongs to Claude. It does not use the credential of a person, such as the member who asks @Claude a question in a channel. The connect form reflects this in its field names, "Claude's access key" and "Claude's access key secret", which an admin fills with values generated in Gong.